A doctoral student wants to pull all of his supervisor's margin notes from a thesis chapter in Google Drive, and his first request named no response fields. That omission matters. According to the google-drive-api skill in Anthropic's claude-tag-plugins repository, the comment endpoints of the Google Drive API v3 require an explicit `fields=` param, because there is no default. The `fields` param selects which response fields come back, and when listing comments it must include comment subfields:

```
GET /files/{fileId}/comments?fields=comments(id,content,author,resolved,replies)
```

This asks for each comment's ID, text, author, resolved state and replies. The list call also accepts `pageSize` and `pageToken` for paging, along with `includeDeleted` and `startModifiedTime`.